`inferenceBedrockServiceTier` is an enum key in Claude Desktop on 3P, labeled "Bedrock service tier" and available since version 1.5186.0. It accepts one of two values, `flex` or `priority`. The app sends the chosen value as the `X-Amzn-Bedrock-Service-Tier` header. For on-demand use there is no value to enter; the key is left unset.